A quiz host wants one scoreboard for teams that are scattered across small groups in a Zoom meeting. Each breakout room has its own meeting UUID, so something has to tie the rooms together. The breakout room guide in the Zoom plugin for Claude recommends using the app's own backend to sync state across rooms. In its example, the frontend registers on room entry by POSTing to `/api/room/register`:

```javascript
const { meetingUUID } = await zoomSdk.getMeetingUUID();
const context = await zoomSdk.getMeetingContext();

await fetch('/api/room/register', {
  method: 'POST',
  headers: { 'Content-Type': 'application/json' },
  body: JSON.stringify({
    roomUUID: meetingUUID,
    parentUUID: context.parentUUID || meetingUUID,
  })
});
```

The `roomUUID` field carries the current `meetingUUID`. The `parentUUID` field carries the original meeting's UUID, which links all breakout rooms to the main meeting, and it falls back to `meetingUUID` because `parentUUID` is null in the main room.